**If I disable projects in Claude Desktop on 3P, does everyone's project get wiped?**

Projects are hidden, not deleted, and they come back when you turn the feature on again. The setting is `projectsEnabled` ("Allow projects"), a boolean managed-configuration key available since version 4.4212.0 that lets users group chats and tasks into projects.

Two things change while the key is off. The tasks and chats that belonged to projects appear ungrouped. More importantly, **Free up space** deletes old ones, along with the files that Claude saved in them. The projects are preserved, but older chats, tasks and their saved files can still be removed by **Free up space** during that period.